`send`, on the Java SDK's beta session events service, is the method that delivers a user message to a Claude Managed Agents session. Its first argument is the session ID, taken from `session.id()`. Its second argument is an `EventSendParams` object that holds the event to deliver. The session's event stream should already be open when `send` is called, because that stream carries only events that occur after it opens.

```java
client.beta().sessions().events().send(session.id(), EventSendParams.builder()
    .addEvent(BetaManagedAgentsUserMessageEventParams.builder()
        .addTextContent("List the failing tests")
        .build())
    .build());
```